**`usageAnalytics.list` and `costAnalytics.list`**

Two IAM permissions control usage and cost reports on Claude Models on Google Cloud (Anthropic managed). `usageAnalytics.list` authorizes two routes and `costAnalytics.list` authorizes one:

```
usageAnalytics.list  GET /v1/organizations/usage_report/messages
usageAnalytics.list  GET /v1/organizations/analytics/usage
costAnalytics.list   GET /v1/organizations/analytics/cost
```

Both permissions belong to `roles/claude.admin`. Even though they are `list` permissions, the predefined roles `roles/claude.user` and `roles/claude.viewer` do not include them.